A user asks a coding agent which of two architectures is riskier, and the answer needs no file edits or other tool calls. The agent's executor model can be instructed to consult its advisor model first on such design, architecture and risk questions through the Claude API's advisor tool (beta). Two Anthropic prompts carry that instruction: the alternative Haiku block for mostly coding workloads and the non-default Opus checkpoint block, the latter adding this exception:

```text
(This does not apply to simple factual lookups or arithmetic; those you answer directly.)
```